A developer who wants a fully supported Claude Haiku model on the Claude API or another Anthropic-operated platform has two Active choices, and their tentative retirement bounds sit about a year apart. The earlier bound, not sooner than October 15, 2026, is for `claude-haiku-4-5-20251001`. The later one, not sooner than October 7, 2027, is for `claude-haiku-5-5`. Neither model has a deprecation date.